Diego, a front-end developer, set a 2pm check in Claude Code. At 2pm Claude was in the middle of a long refactoring response, and the check appeared only after that response ended. He suspects something is broken.

This is how Claude Code runs session-scoped scheduled tasks, the prompts scheduled with `/loop` or by asking Claude. The scheduler looks for due tasks every second and enqueues them at low priority. A scheduled prompt therefore fires between his turns and never while Claude is mid-response. When Claude is busy at the moment a task comes due, the prompt waits until the current turn ends.

In practice the refactor is not interrupted, and a long turn pushes the scheduled prompt back. If Diego needs a check to fire close to its time, he should avoid starting a lengthy request just before it.